An engineer at a network-security startup keeps a reading list for each model his team evaluates. He has an entry for Claude Fable 5.1 and an empty slot for Claude Mythos 5.1, and he keeps searching for a separate safety report to fill it.

One link fills both slots. Claude Fable 5.1 and Claude Mythos 5.1 share a single system card, the document in which Anthropic reports safety evaluations and deployment decisions. It is published at https://www.anthropic.com/claude-fable-5-1-mythos-5-1-system-card, an address that names both models.

The two models are closely related. Claude Mythos 5.1 offers the same capabilities as Claude Fable 5.1 and shares its specifications and pricing, but it is available only to organizations verified through Anthropic's verification programs, such as the Cyber Verification Program. He can record the same system card address under each model.